A game studio generates character dialogue with Claude Platform on AWS, the Anthropic-operated platform reached through AWS. It deletes its logs after three days. When a player reports a glitch from two weeks ago, nothing is left to inspect, and nobody can tell how usage shifted over the month.

Anthropic recommends logging activity on at least a 30-day rolling basis, both to understand usage patterns and to investigate issues. Keeping a window of 30 days or more would have covered the player's report.

AWS CloudTrail can capture requests that go through the AWS gateway, and the studio configures it inside its own AWS account. Inference calls count as Data events, so they need explicit data event logging, at additional CloudTrail cost. Enabling logging doesn't give AWS or Anthropic access to the studio's content beyond what is necessary for billing and service operation.